Who should approve a standard recurring journal entry? The accounting manager does, whatever the amount, under the typical approval matrix in Anthropic's Finance & Accounting plugin. That matrix is an example only, since each organization is meant to set its own thresholds according to its materiality and risk tolerance. It appears in the plugin's `journal-entry-prep` skill, in the knowledge-work-plugins repository on GitHub.